`summary.json` can be left out of a variant directory in a `/claude-api build-eval` eval. The file holds the keys `description`, `label`, `target` and `suspicious` for one version of the Claude app, but the report builder treats it as optional. When it is absent, the builder falls back to the first line of that variant's `change.md`, the file that records what changed and why.